Agents at a property-listing company upload notes about a house, and a pipeline makes several Claude API calls to produce the finished advertisement. The whole run feels slow. The developer who maintains it does not know which call accounts for the delay, and he worries that any speed fix will make the listings read worse.

Both concerns are addressed by a command from the Claude API skill. In Claude Code, he runs:

```
/claude-api latency-optimize
```

The command does two things. First, it measures where the application waits for the Claude API, so he can see where the listing pipeline spends its waiting time. Second, it tests changes that shorten the wait without lowering output quality, which matches his requirement that the advertisements stay as good as they are now.